Some organizations reject the standard admin sign-in of the `ant` CLI for the Claude API. This command normally requests `org:admin` on top of the scopes that any sign-in asks for:

```bash
ant auth login --profile admin --admin
```

When the answer is `This organization doesn't allow signing in without an API key`, you can still obtain a token for managing the organization, though it won't be able to call Claude. Rerun the admin sign-in commands, swapping `--admin` for `--scope "org:admin"`.